**Which Bedrock endpoint type should I default to for Claude?**

*Asked by a cautious team lead:* We don't mind where our requests are processed. I assumed global routing on Amazon Bedrock was the fancier option and cost extra. Should we avoid it?

**Answer:** Global endpoints have no pricing premium, and they're the recommended option on Bedrock's `bedrock-runtime` endpoint. A global endpoint sends each request dynamically to a region with available capacity, which gives maximum availability and uptime. It suits applications where data residency is flexible, and yours fits that description. You select it by adding `global.` to the base model ID, for example `global.anthropic.claude-opus-4-6-v1`. Confirm that your Claude model offers the global type, since the endpoint types vary by model.